An HR director who is not a lawyer has an AI impact assessment in hand and a short call booked with the company's attorney. She needs to know exactly what to raise.

When the ai-governance-legal CLAUDE.md lists the Role as Non-lawyer, the aia-generation skill in Anthropic's claude-for-legal plugin has Claude gather uncertain dates, deadlines, phase-ins and thresholds into a final section titled:

> **Things I'm not certain about — ask your attorney to confirm before relying on this:**

Each item records three things: (1) what was said, (2) what is uncertain about it, and (3) why it matters to the assessment. The skill's purpose is to keep a non-lawyer reader from mistaking a flagged best guess for a checked fact. That section gives her the agenda for the call.